**Q: Any side effects if I simply fire the identical request again when Claude Opus 5.6 can't satisfy my schema?**

A resend is reasonable and can succeed, with two caveats. The situation is a Claude API response with `stop_reason: "schema_enforcement_failed"`, which Claude Opus 5.6 and Claude Sonnet 5.6 return when structured output never matches the schema. If the request uses server tools such as web search, those tools can run again on the second attempt. If you are working on a message thread, send the request as a new thread.

Discard the failed response before resending. Should the second attempt fail too, compare your prompt with your schema and confirm that both ask for the same keys and values. A prompt that requests `summary` while the schema requires `abstract` is the kind of mismatch to look for.